Debugging an assistant that converts sheet-music files for a choir app, a developer assumes the model's decision-making lives on the same machine as the files. He goes looking for the process that chooses the next step and cannot place it.

In Claude Managed Agents, two locations are involved. The Container is an isolated compute instance, and its job is executing the agent's tools: bash commands, file operations and code. The agent loop, meaning Claude plus the tool calls it makes, does not run there. It runs on Anthropic's orchestration layer and acts on the container by sending tool calls. When the assistant renames a file or runs a conversion script, the decision comes from the orchestration layer and the action takes place in the container. The container has no API endpoint, and it is provisioned from an Environment template.